The Orchestrator API is the center of the synchronous path in the reference architecture of the Zoom plugin's guide "Automatic Skill Chaining: REST API + Webhooks", part of Anthropic's knowledge-work-plugins repository. A client or API caller sends its request to it. It relies on three parts: an OAuth token manager, a REST API worker that creates and updates meetings, and persistence that holds meeting state and idempotency keys. The caller gets back an immediate REST result.